**How do I pull the conversation history for one particular chat through Anthropic's Compliance API?**

Use the Compliance API's "Get chat messages" endpoint. It is a GET request, and the chat you want is named in the path by its `claude_chat_id`:

```
GET /v1/compliance/apps/chats/{claude_chat_id}/messages
```

Replace `{claude_chat_id}` with the identifier of the chat. The endpoint retrieves two kinds of information for that specific chat: its message history and its file metadata. Since the path carries a single chat identifier, each request is scoped to one chat, so reading the messages of three different chats means calling the endpoint with three different `claude_chat_id` values.